KARP Inspector Lite is a plugin listed in the Claude marketplace. It is made for Claude Desktop and provides semantic codebase search, meaning that a user can look for code according to what it means instead of relying solely on matching keywords. Its listing sums up the idea as "Find code by meaning, not just keywords."